The early results looked excellent, but they came from a handful of participants, and the program director is uneasy about sizing the next study on them. He suspects the real benefit is more modest.

His concern is reasonable: an effect size from a small Phase 1 cohort may be an overestimate. After drafting a clinical trial protocol with Claude, he can test the assumption with a follow-up prompt about statistical power:

```
How does our power change if the effect is smaller than we assumed?
```

In one example, for illustration purposes only, Claude shows power of 90%, 77% and 58% for effects of 3.0, 2.5 and 2.0 points. His own figures will depend on his study. He takes Claude's answer to the team's biostatistician, who should confirm the sample size.